**Q: Our engineering director wants to keep an eye on what Claude Security turns up, but she won't be working the findings herself. What should I give her?**

The View role fits her. It is meant for members who just need to stay informed about a Claude Security Project. Click Share in the Project and assign her View. If she later wants to update a finding's status or start a fix, that is what the Triage role provides, and managing settings or access calls for the Full role. One prerequisite applies to her as well: each person who uses Claude Security needs a seat that includes Claude Code. Claude Security, which scans your repositories for vulnerabilities from within Claude.ai, is in beta and available to Claude Enterprise accounts.